Escaped quotes are piling up in a board-game rules assistant, where a Java developer writes JSON arrays and objects as string literals to attach to Claude requests. One missing bracket has already cost an afternoon.

Ordinary Java collections do the job in the Anthropic Java SDK. `JsonValue.from(...)`, on the class `com.anthropic.core.JsonValue`, converts a `List` into a JSON array and a `Map` into a JSON object, and the two can be nested to any depth:

```java
import com.anthropic.core.JsonValue;
import java.util.List;
import java.util.Map;

// ["Hello", "World"]
JsonValue array = JsonValue.from(List.of("Hello", "World"));

// { "a": 1, "b": 2 }
JsonValue object = JsonValue.from(Map.of("a", 1, "b", 2));

// { "a": [1, 2], "b": [3, 4] }
JsonValue nested = JsonValue.from(Map.of("a", List.of(1, 2), "b", List.of(3, 4)));
```

The third value shows a map whose entries are lists, which becomes an object with two array properties.